A developer may want a conversation summarized at a moment the application picks, before any limit is reached. Anthropic gave applications that choice on September 14, 2026, with a beta release for select models on the Claude API. The application itself now decides when the summary is made. The feature is called on-demand compaction.